To locate a key held in Azure Key Vault, the Claude API needs three values: the vault's data-plane URI, the Azure AD tenant ID, and what the key is called inside the vault. The URI follows either `https://{vault-name}.vault.azure.net` or `https://{hsm-name}.managedhsm.azure.net`. In `POST /v1/organizations/external_keys`, which creates the external key config, these values become `vault_uri`, `tenant_id` and `key_name` in a `provider_config` with `type: "azure"`.

```json
{
  "provider_config": {
    "vault_uri": "https://{hsm-name}.managedhsm.azure.net",
    "tenant_id": "<Azure AD tenant ID>",
    "key_name": "<key name within the vault>",
    "type": "azure"
  }
}
```